A crossword-hint app lets solvers switch models mid-chat from a settings menu, and its developer assumed that the Python SDK would smooth over any refusal. An exception reaches her code instead.

The app uses the helper for message threads, the beta Messages API feature that keeps a conversation server-side. By default the helper passes two errors through to the application. `thread_fingerprint_mismatch` is a 400 returned when a fixed field such as `model` changes, and the remedy is a new thread with the full conversation. `thread_unsupported_request` means that the API refuses to use a thread for the request.

One setting changes the handling of the second error:

```python
thread = client.beta.messages.thread(
    model="claude-opus-5-6",
    max_tokens=16000,
    unsupported_request_behavior="continue_unthreaded",
)
```

With `continue_unthreaded`, the helper answers `thread_unsupported_request` by sending that turn and all later ones without the `thread` field. The model switch still needs its own new thread.